With a product launch two weeks away, the team behind a podcast show-notes generator asks whether an old opt-in header in their Claude API calls must be removed now or can wait.

The header is `anthropic-beta: skills-2025-10-02`, which belongs to the beta period of the Skills API, the endpoints for creating and managing Agent Skills (folders of instructions, scripts and resources). That API has left beta, and no beta header is needed to call it.

The cleanup can wait, because migration is optional. Requests that carry the header continue to work and continue to return the beta response shapes, so the existing integration behaves as before until the team changes it. Dropping the header is the switch: those requests then return the new shapes, for example `display_name` in place of `display_title`. Deleting a Skill then also deletes all of its versions, so delete calls need review.